A freelance email designer wonders how finely an AI assistant can edit a layout for her clients. Can it swap one image or restyle one part, or does it only produce a whole email at once?

The tool names in the Campaign Monitor plugin for Claude show block-level editing. Every drafting tool starts with `draft_campaign_`. Seven handle creation, branding, summaries, styling, removal and finishing:

```
draft_campaign_create
draft_campaign_get_branding
draft_campaign_get_email_summary
draft_campaign_update_global_styles
draft_campaign_update_section_style
draft_campaign_remove_block
draft_campaign_finalise_email
```

Four block types (button, image, social links and text) each have an add tool and a replace tool:

```
draft_campaign_add_button_block
draft_campaign_replace_button_block
draft_campaign_add_image_block
draft_campaign_replace_image_block
draft_campaign_add_social_links_block
draft_campaign_replace_social_links_block
draft_campaign_add_text_block
draft_campaign_replace_text_block
```

The email that results is saved as a draft to review and send in Campaign Monitor.